A developer writing her first tool-using agent in Python on the Claude API wants a short, copyable way to end a loop that keeps looking things up, while still getting a decision out of it.

The Claude Cookbook's latency optimization guide pairs a turn cap, a limit on model calls enforced by your code, with a last-call message:

```python
while len(calls) < desk_agent.TURN_CAP:
    ...
    if len(calls) == desk_agent.TURN_CAP - 1:
        results = [f"{r}\n\n{desk_agent.TURN_CAP_MESSAGE}" for r in results]
```

Here `desk_agent` holds the constants for the cookbook's claims agent, and `TURN_CAP` is 16 calls. The `while` condition stops the loop at that count. After the 15th call, the `if` appends `TURN_CAP_MESSAGE` to each item in `results`, telling the model that its next call is its last. Without that message the cap would end the task mid-lookup with no answer. She should set her own cap above what healthy tasks need.